An IT coordinator is preparing a rollout checklist for her university's new Claude deployment. She wants to note which data-related capabilities are already switched on, and she has pencilled in "exports, activity logging, response ratings" as available from day one.

For Claude for Education, that line needs correcting. Three capabilities are disabled by default:

- Primary Owner Data Exports
- Audit Log
- Thumbs Feedback

The Primary Owner is the person whom the university designates to manage its Claude for Education accounts and their data. These off settings reflect Anthropic's default approach to Claude for Education. They are defaults and can change: a university with a legitimate need to access data can have its Primary Owner ask Anthropic support to enable access. Her checklist should mark all three as disabled by default.